Amazon Bedrock's InvokeModel API (`bedrock-runtime`) takes the beta value for computer use in the request body. To call `computer_20251124`, an earlier beta version of the tool that gives Claude screenshot, mouse and keyboard control of a desktop, put `computer-use-2025-11-24` in the body's `anthropic_beta` array instead of sending it in a header. The relevant part of the body is:

```json
{
  "anthropic_beta": ["computer-use-2025-11-24"]
}
```